Code that modifies past turns before calling the Claude API, for example by dropping or rewriting earlier messages, has more than prompt cache restarts to consider. Certain edits to conversation history are checked by the API itself. The feature behind those checks is preserved thinking, and an application that edits history in this way may have to go through a preserved-thinking migration. The Preserved Thinking documentation states which edits fall under the checks.